**Q: Setting up Claude Platform on AWS for the first time. I assumed I'd grab one of the Bedrock clients. What do I really need?**

Claude Platform on AWS has its own SDK client, `AnthropicAWS`. The Bedrock clients, `AnthropicBedrockMantle` and `AnthropicBedrock`, belong to the Amazon Bedrock integrations.

Setup with `AnthropicAWS` involves five topics:

- SigV4 authentication.
- A credential precedence order, which determines which credential is used when more than one is present.
- Short-term API keys.
- A `workspace_id`.
- Region requirements.

Go through all five before your first call, using the `AnthropicAWS` instructions for your SDK language.